**Jagged compaction**

Jagged compaction is a timing pattern for client-side pruning in Claude API agent loops. Bulky tool results are allowed to build up and are then dropped in a single pass, for example at task boundaries. Between prunes the message array stays byte-identical. Each boundary prune costs one cold cache miss, and prompt cache reads pick back up afterward. On models with a preserved thinking check, collapsing earlier tool results invalidates later thinking blocks, so the next request can be rejected.